All of Bram's automation for his company's Claude organization runs on one administrator credential. He now wants the same job to direct a project area's transcript copies to the company's bucket, and he has to decide which credential to use.

The setting is `inference_data_privacy`, a parameter of the Claude API's Create Workspace endpoint (`POST /v1/organizations/workspaces`, beta organization API) that requires `efs-2026-10-01` in the `anthropic-beta` header. Setting it takes an OAuth token or an API key that belongs to a user or a service account.

An Admin API key has a single narrow permission here: it can set `safeguards_storage` to `none`, and only if the organization is on zero data retention and the change doesn't detach storage. It cannot set `transcripts_storage`, so Bram moves this job to an API key owned by a service account.